When a person returns from Claude's approval page, your connector's authorization server has to find the original request from Claude, plus the `nonce` and code verifier it stored for this sign-in. All of them sit under one key, and the returned `state` is that key. The server generated it as a new random value when it validated and saved Claude's request in the browser session. Passing it through your pages also prevents mix-ups between two open tabs. Signing up with Claude from a connector is in beta.